# One write and one read under CMEK, step by step

A request that stores data at Anthropic involves two kinds of keys when customer-managed encryption keys (CMEK) are in use. Data keys belong to Anthropic's side and encrypt the stored data. Your own key sits in your key management service (KMS) and encrypts, or wraps, those data keys. The arrangement is called envelope encryption.

**Writing.** Anthropic encrypts the new data with a data key. To write it, Anthropic calls your KMS and asks it to wrap or unwrap a data key with your key.

**Reading.** Getting the data back also depends on your KMS, because reading stored data means another request to wrap or unwrap a data key.

**What travels.** Data keys are the items that cross between Anthropic and your cloud. Your key stays inside your KMS the whole time, and Anthropic holds no copy of it. The stored data is never sent to the KMS either. Your cloud therefore holds your key and its audit log, while Anthropic holds the data keys and the stored data.

**What it costs in time.** Every wrap and every unwrap is a round trip to your KMS. Reads and writes of stored data can take slightly longer as a result.

**What it leaves behind.** Your cloud's audit log can record each operation that Anthropic performs with your key. On some providers that logging has to be switched on, and in those cases it is listed as a prerequisite of CMEK setup. Anyone reading AWS CloudTrail should know that some of the entries there are errors that are expected.